**`sandbox.excludedCommands` in Claude Desktop SSH remote sessions**

`sandbox.excludedCommands` is a Claude Code setting that lists commands the sandbox doesn't cover. In a Claude Desktop SSH remote session, Claude Code runs on the remote host, and the commands in this list fall outside the sandbox there. Setting Claude Desktop's `sshHostSandboxUnavailable` key to `refuse`, which stops sessions on hosts where the policy's sandbox can't start, doesn't end a session over these entries. Where Claude Code reports such commands under `refuse`, Claude Desktop displays the `overridden` warning and lets the session continue.